`api_error_status` is a field of type `int | None` on `ResultMessage` in the Claude Agent SDK for Python. Added in version 0.1.76, it surfaced the HTTP status code of a failing API call, for example 429, 500 or 529. The field was provided as a safe-to-log value for classifying API failures when `is_error=True`.

```python
def log_failure(result: ResultMessage) -> None:
    if result.is_error:
        print("API status:", result.api_error_status)
```